**Linked billing: what can pay**

Linked billing (beta) lets Anthropic bill a customer's Claude Console organization directly for Claude requests that a platform runs for it. Four funding sources can pay for that usage:

- Credit the customer purchased, which is its prepaid balance
- The customer's invoice, if the customer is billed monthly
- Billing corrections from Anthropic
- Credits written into the customer's agreement

Some promotional credits can't be used, and Anthropic may update the list as its credit programs change.